# Computable and non-computable claims: immunogenicity and PK in Binder Gauntlet

The developability reference of Binder Gauntlet, a binder-design skill in Anthropic's anthropics/life-sciences GitHub repository, restricts what Claude may assert about a de novo protein's immunogenicity and pharmacokinetics (PK).

Immunogenicity is handled only as far as it can be computed. The calculation depends on an HLA class II binding predictor being installed, and licensed where a licence is required. NetMHCIIpan, IEDB consensus and MixMHC2pred are the named examples. With such a tool available, Claude scans 15-mers (peptides of 15 residues) from the design against a reference DRB1 panel. Without one, immunogenicity goes on the list of items marked "not checked".

The outcome of a scan is expressed as a density: the number of predicted strong binders per 100 residues. Claude sets this figure next to the same density for reference proteins that went through an identical run. This matches the general rule of the developability checks, which is to report values, compare them with reference proteins or controls, and not invent pass/fail cut-offs.

One description is ruled out entirely. Claude is never to call a de novo sequence "human-like". According to the reference, the levers that can be computed are epitope density and aggregation risk, and the assays that decide the question are in vitro: MAPPs and donor T-cell assays.

A parallel limit applies to PK. Claude writes a note stating the design's intended use, chosen from bare binder, Fc fusion, albumin-binder fusion, multimer or imaging tracer, together with the half-life class implied by that format. The instruction that closes the item reads: "Do not claim a sequence-derived PK."